**I assumed archiving an agent would just give me an empty response or a success flag. Is there anything worth parsing?**

There is a full object to parse. The beta Archive Agent endpoint of the Claude API, `POST /v1/agents/{agent_id}/archive`, returns a `BetaManagedAgentsAgent` object, which is the API's representation of a Managed Agents `agent`. In the sample 200 response, the JSON identifies itself with `"type": "agent"` and describes the agent in detail. A few of its fields look like this:

```json
{
  "id": "agent_011CZkYpogX7uDKUyvBTophP",
  "name": "My First Agent",
  "type": "agent",
  "version": 1
}
```

That excerpt is shortened. The complete sample also covers the agent's model, system prompt, tools, skills and MCP servers.